While tidying an old device management profile for Claude Desktop, a systems administrator finds a line meant to keep the built-in plugin marketplaces away from users. He worries that deleting it will make them reappear across his third-party deployment.

The line is `disableDefaultPlugins`, and Claude Desktop v1.18286.0 (2026-07-02) removed that configuration key. The reason was that the deployment type already decided the outcome: third-party deployments always skip the default plugin marketplaces, and standard deployments always include them. The key no longer had an effect in either case.

On v1.18286.0 and later, he can delete the line with no change for his users. A colleague running a standard deployment cannot use the key to hide the default marketplaces either.